An empty response on the Claude Messages API is one whose `content` has no blocks. With async tools, where a slow call is answered as `"running"` and completed later, the response that ends Claude's turn can be empty. A loop that appends every response to `messages` needs a check that skips this one. The API does accept an empty response followed by the late `tool_result` block, but Claude might then call `wait`, its tool for pausing until a result arrives, and not report the result.